# Questions and Answers on the Initiating-Coverage DCF Process

The answers follow the discounted cash flow (DCF) guidance in the initiating-coverage skill's valuation reference, from the equity-research plugin of Anthropic's financial-services repository.

**In what order is the model built?**
There are eight steps. Historical analysis leads, followed by revenue projections, operating expense projections and unlevered free cash flow. Terminal value and the weighted average cost of capital (WACC) come next. The cash flows are then discounted to present value, and enterprise value and equity value are calculated last.

**How much history is needed?**
The analyst gathers 3-5 years of financials, reviews growth rates and margins, and looks for trends and cyclicality. Historical free cash flow (FCF) is `EBIT(1-Tax Rate) + D&A - CapEx - Change in NWC`, where D&A is depreciation and amortization, CapEx is capital expenditures and NWC is net working capital.

**How are costs forecast?**
Cost of goods sold (COGS) is a % of revenue. So is R&D, which is critical for tech and pharma companies. SG&A (selling, general and administrative expense) is often semi-fixed, and its % of revenue reflects scale effects. D&A depends on the CapEx assumptions. Subtracting COGS and operating expenses from revenue gives EBIT.

**What commonly goes wrong?**
The reference lists five pitfalls. Growth is double-counted when high growth is projected without matching CapEx and NWC investment. Terminal growth is set above long-term GDP growth. Cyclicality is ignored when earnings should be normalized. Net income is used in place of unlevered FCF. Finally, the discount rate fails to match the cash flows, although unlevered FCF belongs with WACC.